A team has 7 calendar days to notice, investigate, and respond to a Safety Case from Anthropic, so its tools should check for new ones on a regular basis. With the Safety Cases API (beta, within the Compliance API), each check can pick up where the last one stopped. The first run lists Safety Cases with no time filter and records the highest `updated_at` among them. Later runs send that stored timestamp and get back whatever opened, closed, or was given a Safety Notice, meaning a message from Anthropic, since then. The parameter that carries the timestamp is `updated_at[gte]`.